**Five mistaken beliefs about securing Claude Managed Agents**

*"Self-hosting is the recommended starting point."* For Claude Managed Agents (beta), the recommendation is a cloud sandbox. A self-hosted sandbox is for the case where the agent's tools must run on infrastructure you control, and securing it becomes your job.

*"Leaving out the network setting is safe."* An environment created without `networking` might end up `unrestricted`. Set `networking.type` to `limited` and allow only the hosts that the agent needs. That setting applies to cloud environments; with a self-hosted sandbox, equivalent limits go in your own firewall.

*"A limited network makes permissive tools acceptable."* The rule for tools still applies. If an agent reads untrusted input, none of its tools that run commands, write files or change records should use the `always_allow` permission policy.

*"Every organization needs an IP allowlist."* The allowlist, which an organization admin sets up to limit where requests can come from, is optional. It suits organizations on the first-party Claude API whose requests leave from fixed public IP addresses under their control. It carries a risk too: any address that you miss can be locked out.

*"The security command fixes the problems it finds."* The Claude API skill bundled with Claude Code includes this check:

```text
/claude-api managed-agents-secure
```

It inspects an agent along with its environments and vaults, measured against Anthropic's secure deployment guide, and it leaves everything unchanged. You receive a report of the settings to change, each with a recommended value, plus questions that only you can answer. Prepare by updating Claude Code and setting up the `ant` CLI for the workspace that the agent is in.